**Incident note: finishing the cleanup after a suspected encryption key leak**

*Deployment:* self-hosted Claude Managed Agents on Docker Compose.

*Background:* We rotated the encryption key because it might have leaked. That rotation left a gap. A person who has the earlier encryption key and an old backup remains able to sign workers' tokens. Closing the gap means replacing the signing key, stored under `worker_token_key`.

*Timing:* The replacement happens during the upgrade, immediately after the database backup, and every server must be stopped first.

*Commands:* We run these from the old Compose directory. On 0.15.0 or earlier the service is named `cma-onprem` instead of `cma-server`.

```bash
docker compose stop cma-server

echo "DELETE FROM store_config WHERE key = 'worker_token_key';" \
 | docker compose exec -T postgres sh -c 'psql -U "$POSTGRES_USER" -d "$POSTGRES_DB"'
```

Nobody has to generate a new signing key by hand. The new release creates one when it starts.

*If the upgrade finishes before this step is done:* Stop running work, carry out the same two steps, and start the new release again. In that case every command runs in the directory of the stack that is currently running.

*Related check:* Any secret exposed by an earlier release stays valid until it's replaced, so we also looked at the server log. An environment key can end up there when someone passes it to `cma-server-admin` in place of an ID. The check is a log search for values of the form `sk-ant-oat01-...`, followed by replacement of each key found. This part doesn't have to wait for the upgrade.